**Do the Consumer Terms and Privacy Policy carry over to Claude for Education?**

*I read Anthropic's Consumer Terms of Service and Privacy Policy back when I had a personal plan. I figure the same documents cover my university's Claude for Education account too, correct?*

That assumption doesn't hold, because it depends on Anthropic's role. Anthropic's Privacy Policy describes how Anthropic collects, uses and shares personal information when it acts as a data controller in providing the Claude services to your university. Where Anthropic acts as the data processor, however, the Anthropic Consumer Terms of Service and Privacy Policy do not apply to use of the Claude for Education plan. What governs your use of the account is the agreement between Anthropic and your university, and your Claude for Education administrator can give you its details.